**Is there an official way to call Claude from Rust, or do I have to write my own HTTP wrapper?**

You don't need to write your own wrapper. The Anthropic SDK for Rust gives Rust applications access to the Claude API, and it is published on crates.io under the name `anthropic`. Anthropic develops and maintains that crate as of version 0.1.0. Pay attention to the version number, because releases 0.0.9 and below under the same name were a community-built SDK with a different API. The Anthropic-maintained SDK is in public beta, so it is pre-release software and later releases may include breaking changes that require updates to your code.